**`claude://claude.ai/chat/{conversation-id}` and `claude://claude.ai/project/{project-id}`**

These two deep links open something that already exists in Claude Desktop for macOS, Windows, and Linux. The `chat` form opens a specific conversation and the `project` form opens a specific project, each identified by its ID.

```
claude://claude.ai/chat/{conversation-id}
claude://claude.ai/project/{project-id}
```

The placeholder in braces is replaced by the UUID that appears at the end of the chat or project URL in Claude. A missing or invalid ID has a fallback: Claude shows the recent chats for a chat link and the projects list for a project link.